**Can Okta find dormant Claude accounts and unused admin keys?**

*We use Okta, so I assume we can switch this on today?*

Not yet: it was announced as soon to be available in beta, and only to select customers who use Okta Identity Security Posture Management alongside either Claude Enterprise or Claude Platform. The integration uses the Claude Compliance API, through which security platforms monitor Claude activity, to bring Claude usage into Okta Identity Security Posture Management. There, Claude user activity is put in context with signals from other identity platforms, SaaS tools, and cloud providers. Teams can detect misconfigurations and risks such as overprivileged users, dormant accounts, and unused admin keys, then remediate them by severity.